**Q: We enabled `Files.ReadWrite.All` for the Microsoft 365 connector in Claude Desktop. Claude reads a PDF form on OneDrive fine, so why won't it fill in the fields or change one paragraph of a Word document?**

No permission choice changes this. The Microsoft 365 connector in Claude for Government hands Claude the text of a PDF or Office file, not the file itself, whichever permissions are selected. `Files.ReadWrite.All` allows actions such as creating, replacing, moving, and deleting files, but Claude still can't fill in a file it read or alter part of it. For that kind of edit, have the member download the file and attach it in Cowork. Attaching it in Chat also works, provided **Advanced file analysis** is turned on.